**Q: My Python logger calls `block.text` on everything in the response. Now that I've added thinking and a tool, what should it read instead?**

Branch on the block's type, because each type keeps its content in a different field. For a Claude API response in the Python SDK, loop over `response.content` and match on `block.type`:

```python
for block in response.content:
    match block.type:
        case "thinking" if block.thinking:
            print(f"[thinking] {block.thinking}")
        case "tool_use":
            print(f"[tool_use] {block.input['id']}")
        case "text":
            print(f"[text] {block.text}")
```

Reasoning is in `block.thinking`, tool arguments are in `block.input` (this tool takes an `id`), and ordinary output is in `block.text`. The guard `if block.thinking` skips thinking blocks whose text is empty. Request `thinking={"type": "adaptive", "display": "summarized"}` so that thinking blocks have text to show.